**Q: An empty `thinking` block plus two `tool_use` blocks came back from Claude. Silent step or not?**

**A:** Silent. In Anthropic's Python loop for reminding a quiet agent, a step is silent when `response.content` holds no non-empty `text` block and no non-empty `thinking` block. Tool calls don't count as speaking. The loop tracks this with a `spoke` flag that begins each step as `False`:

```python
spoke = False
for block in response.content:
    match block.type:
        case "text" if block.text:
            print(block.text)
            spoke = True
        case "thinking" if block.thinking:
            print(f"[update] {block.thinking}")
            spoke = True
```

Either kind of printed text flips the flag to `True`. The check relies on `thinking={"type": "adaptive", "display": "updates"}`, the Claude API beta `thinking-display-updates-2026-08-18`, under which a `thinking` block with text is a progress update.